**Decision guide: what to ask the Steadybit connector before choosing an experiment**

The Steadybit connector in the Claude marketplace can help decide what to test before any chaos experiment (a test that injects a fault) is started. The right request depends on what is still unknown.

**If the layout of the systems is unclear,** ask Claude to browse environments, teams and services. The connector's tools include `list_environments`, `list_teams` and `get_service`.

**If the question is which machine or workload to aim at,** ask for a target search. Targets in Steadybit cover hosts, containers, Kubernetes workloads and cloud resources, and Claude searches them using Steadybit's query language. It can then inspect a target's attributes. The target tools are named `get_target` and `get_target_stats`.

**If it is uncertain what a team may do,** ask which chaos actions your teams are allowed to use. Claude can see this through the connector, whose tool list includes `get_action`.

**If the service is known but its risks are not,** ask for reliability advice or a service risk report. The tools `get_reliability_advice` and `get_service_risk_report` carry those names.

**If the service is chosen but no experiment comes to mind,** ask for suggestions. The connector's listing says that Steadybit's AI can propose experiments fitted to a particular service and to the places where it is weak.

Answers to these requests reflect the permissions of the person asking, because the connector acts as that user and is limited to their teams, those teams' environments, and the actions those teams may run.